A tutoring platform that sells a Claude-based assistant to schools rebuilds its customer records every week. As a side effect, the job assigns each school a new identity for its requests. The developer adding enterprise safeguards wonders whether that churn matters.

It does. When a company offers Enterprise Frontier Safeguards (EFS) to its end customers, meaning its own customers, an end customer's user profile shouldn't change. If a change is needed, it shouldn't happen more than once in any 30-day period. A weekly reassignment exceeds that limit several times over.

The developer should save each school's user profile ID with the school's record, have the rebuild job preserve it, and send that ID on each request. For a necessary change, recording the date makes it possible to check that the same school's profile isn't changed a second time within any 30-day period.